**The role of `ANTHROPIC_WEBHOOK_SIGNING_KEY` in a Go handler**

Webhooks from Claude Managed Agents carry a signature, and `ANTHROPIC_WEBHOOK_SIGNING_KEY` is the key against which it is verified. A Go handler does not need separate code for verification and parsing, because one beta SDK call handles both when given the raw body and the HTTP headers. That call is `client.Beta.Webhooks.Unwrap`, and the parsed event's `Data.Type` is the value to switch on.

```go
event, err := client.Beta.Webhooks.Unwrap(rawBody, r.Header)
if err != nil {
    return
}
fmt.Println(event.Data.Type)
```